**Briefing: where Respiro's creator worked and where he shared his work**

**Subject.** Kostiantyn Vlasenko is the creator of Respiro, an iOS app for stress management that he built with Claude Code. At the time of his profile he was a project manager at Mythical Games, based in Kyiv.

**Where the details come from.** Vlasenko gave them in the Claude Code Day Zero Questionnaire™, part of his May 1, 2026 profile in Anthropic's "Day zero: founder stories" series. The questionnaire asks founders an identical set of what it calls "silly questions", with the aim of learning more about the person behind the keyboard. The figures below are his own approximate estimates from that time.

**How he divided his working time.**
- His main setup, used about 70% of the time, was a MacBook connected to an external monitor, keyboard and mouse.
- Away from home he worked on the laptop alone, which accounted for around 20%.
- His phone covered about 10%, usually when an idea came to him and he didn't want to wait.

He added that his cat was often on the desk, keeping him company.

**What he shared publicly.** Vlasenko said he actively ran an account on Threads. It covered the things he was building, his experiments and his Claude workflows, and he also used it to help others set up their own systems. He mentioned the account while answering a question about open browser tabs, of which he had around 5.